Hoping to capture any extra detail a gardener mentions, the developer of a plant-care app leaves the plant record open-ended with `"additionalProperties": true`. The first request to the Claude API fails with a 400 error.

Structured outputs make Claude's JSON follow a JSON Schema, and they require `additionalProperties` to be `false` for objects. Any other value is rejected, for JSON outputs and for tools with `strict: true` alike. Claude can then return only the keys that the schema lists, so each detail worth capturing needs its own property. The rule covers nested objects as well:

```json
{
  "type": "object",
  "properties": {
    "species": { "type": "string" },
    "watering": {
      "type": "object",
      "properties": { "days_between": { "type": "integer" } },
      "required": ["days_between"],
      "additionalProperties": false
    }
  },
  "required": ["species", "watering"],
  "additionalProperties": false
}
```

When the keys can't be known in advance, use an array whose items each have a `key` and a `value`.